**Can I decode the resumption token to get at the unfinished text Claude was writing? It seems like it must be in there.**

No. The resumption token that Resumable Messages return when a turn pauses is opaque, and whoever holds it can't read the output in it. That includes your own application. Its use is to go back to the API, together with the complete blocks, so that Claude continues the turn from where it stopped.

To display partial output when a response stops inside a block, read it from `incomplete_content` or from that block's stream events instead, unless the stop is a `refusal`. Resumable Messages are in beta and need the `resumption-2026-10-08` header.